**Q: Why do I only see pieces of the JSON going to my tool?**

*So I've been poking at a streamed request with tools in Ruby, and the arguments don't show up as one blob like I expected. Is that normal, and which event should I be looking at?*

That is normal. In the Anthropic Ruby SDK, tool input (the arguments Claude supplies for a tool call) arrives in a stream as fragments. On a new stream created with `tools:`, filter for `Anthropic::Streaming::InputJsonEvent` and read its `partial_json`:

```ruby
stream.each { |event| print(event.partial_json) if event.is_a?(Anthropic::Streaming::InputJsonEvent) }
```

Here `stream` comes from `client.messages.stream` with your `tools:` argument. Each `partial_json` value is one fragment, which suits a live display. For the complete input, use `stream.accumulated_message`, which holds it already parsed.